**Ops person here. For each way of building on Claude, who keeps the thing running?**

*The developers haven't chosen an approach yet, and I want to know what my group would inherit.*

The answer changes with the build path, and there are three:

- **Messages API:** your organization runs its own infrastructure, along with its own tools and an agent loop that your developers write.
- **Claude Agent SDK:** your organization operates the process the SDK runs in. The SDK supplies the agent loop and tool execution inside that process.
- **Claude Managed Agents:** Anthropic hosts the runtime, together with the agent loop and tool execution.

Your group therefore has an environment to run on the first two paths, while the third moves the runtime to Anthropic.